Strategic Advice Manager®, abbreviated SAM, is Conquest's AI expert system. The Claude marketplace listing for the Conquest MCP Server, which connects Conquest to Claude, assigns the calculations to it: SAM "does the math, so every number stays explainable and auditable." A Claude user with the server connected can explore strategies that come from SAM.